**Changes to billing email recipients**

*I'm new to this API. If someone edits who receives our billing emails, what does the compliance feed tell me about it?*

The compliance activity feed, `GET /v1/compliance/activities` in the Claude API, records a `billing_emails_updated` activity when the organization's billing email recipients are updated. Three fields describe the recipients:

- `to_email_count`: the number of "to" recipients.
- `cc_email_count`: the number of "cc" recipients.
- `primary_email_set`: a boolean that says whether a primary billing email is configured.

All three are optional and can be null, so check that they are present before using them. For example, a `to_email_count` of 2 with a `cc_email_count` of 1 means two "to" recipients and one "cc" recipient.